`webinar.rtms_started` is the webhook event for Zoom Realtime Media Streams (RTMS) on Zoom Webinars, according to the zoom-rtms skill in the Zoom plugin for Claude. The skill says webinars otherwise work the same as meetings, though webinar scopes and event subscriptions must be added. It also flags a naming detail: the webinar payload still uses `meeting_uuid`, not `webinar_uuid`.